# Comparison: chatbot-nodejs-quickstart and zoom-chatbot-claude-sample

Two of Zoom's official Team Chat samples teach different things, according to the samples reference in the Zoom plugin of Anthropic's knowledge-work-plugins repository.

| Aspect | chatbot-nodejs-quickstart | zoom-chatbot-claude-sample |
|---|---|---|
| Rating | Beginner | Intermediate |
| Best for | Tutorial series | LLM integration pattern |
| Configuration shown | An `.env.example` file | `ANTHROPIC_API_KEY`, `ZOOM_CLIENT_ID`, `ZOOM_CLIENT_SECRET`, `ZOOM_BOT_JID` |

The quickstart is broad. Its 9 official episodes go through setup and sending messages, handling events, slash commands, Markdown and emojis, reactions and interactive messages, threaded replies, message search via API, message scheduling, and Zoom Workplace App integration. The code is an Express app in `server.js` with EJS templates under `views/`. Webhook events and the OAuth flow are handled by `routes/zoom-webhookHandler.js` and `routes/oauth-routes.js`, while `utils/zoom-api.js`, `utils/zoom-chatbot-auth.js` and `utils/validation.js` supply API helpers, token generation and webhook signature verification. From this sample the reference takes its list of practices: signature verification on every webhook, credentials held in environment variables, modular routes, try/catch error handling, and an immediate 200 response to webhooks.

The Claude sample concentrates on connecting a chatbot to a large language model (LLM). Of its four environment variables, one is the Anthropic API key and three are Zoom values. It shares the Intermediate tier with five other samples. Two of them also integrate an LLM: zoom-cohere-chatbot-sample for Cohere and zoom-cerebras-chatbot-sample for Cerebras. The remaining three are unsplash-chatbot (API integration with a database), zoom-team-chat-shortcut-sample (shortcuts and UI elements) and rivet-javascript-sample (Rivet SDK usage).